Limiting a chat to trusted devices is what Claude asks to do the first time a person uses their Mac from their phone in Claude Duet. The limit can't be undone, and the user signs in again if prompted. To keep using that chat, each device must be verified every 18 hours with face, fingerprint, or passkey, or by signing in again. Some features, such as routines, work differently in that chat.